The `/tabular-review` skill, part of Anthropic's corporate-legal plugin, gives `date`, `duration` and `currency` columns two checks in its normalization pass, the column-by-column reading that follows extraction. First, Claude is instructed to check that formats are consistent and to normalize them. Second, it is to flag implausible values as `needs_review`, the state for cells where a human must make the call. The skill's examples of implausible values are a 99-year term and a $1 cap.